Claude in Chrome, which lets Claude take browser actions, changed in the Claude Code VS Code extension with version 2.1.349, released December 16, 2026. When it was enabled by default, it began to follow the session's permission mode. In practice, auto mode and bypass mode no longer asked before browser actions.